**Q: What goes in the strandedness column for nf-core/rnaseq?**

One of four values: `auto`, `forward`, `reverse` or `unstranded`. The column is required in the samplesheet, the CSV file that lists the samples and their FASTQ files.

The reference page for nf-core/rnaseq 3.22.2 in the nextflow-development skill of Anthropic's Bio-Research plugin recommends `auto`, which means strandedness is inferred from the data. For the explicit values, that page gives its own mapping to protocols:

- `forward` is listed for TruSeq Stranded and dUTP protocols.
- `reverse` is listed for ligation-based protocols.
- `unstranded` is listed for non-stranded protocols.